**Having the debrief brief ready before the meeting**

A hiring panel should find its brief waiting when the debrief begins. Claude Cowork can check the hiring folder each weekday at 9am, pick out candidates with a complete set of scorecards, run the `/recruiting-pipeline` skill on them and save each brief in the role's debrief folder. This is a scheduled task, created from Scheduled in the sidebar or by typing `/schedule`:

```
/schedule Weekdays at 9am. Check the hiring folder for candidates with all scorecards in, run /recruiting-pipeline on each, and write the brief to Hiring/<role>/debrief.
```